**Q: Does Claude Code ever prepare its conversation summary ahead of time? And if so, is that free?**

It can, through a feature called precompute compaction, and it is not free of usage. Automatic compaction replaces a long conversation with a summary. With precompute compaction, Claude Code can write that summary in the background before your context fills up, so you spend less time waiting when automatic compaction runs.

The trade-off is that every background summary counts toward your usage. The feature can run on Pro, Max, Ultra, and Team plans in supported session types, and it requires feature-flag fetching. If you'd rather have the summary written at the moment of compaction, turn it off in a settings file:

```json
{
  "precomputeCompactionEnabled": false
}
```

That value also disables idle compaction in the VS Code chat panel and the desktop app.